An admin may want to see all extension attributes set on an Entra user for the Claude Office add-in while not knowing what they are called. Fetching the user from the `/beta/` version of Microsoft Graph and filtering with `jq` for keys beginning with "extension" lists them all:

```bash
az rest --method GET --uri "https://graph.microsoft.com/beta/users/<upn>" | jq 'to_entries | map(select(.key | startswith("extension"))) | from_entries'
```

This technique is given in the `update-user-attrs` command of the `claude-for-msft-365-install` plugin.